**Finance is asking whether Anthropic's roughly 75% cost drop between the Haiku models on Claude Managed Agents is an all-in number. I assumed it covers the whole invoice?**

It covers tokens only. For both Claude Haiku 4.5 and Claude Haiku 5.5, Anthropic priced each request individually at list prices, with 5-minute prompt caching, and excluded session runtime. Any runtime cost for your own sessions has to be accounted for separately.

Finance should also know the sample behind the figure. The costs come from one run per model on October 7, 2026, over an internal set of 79 scripted agent tasks, with each task attempted five times per model. Treat the 75% as a token-cost comparison on that task set and that date.